**Q: Can I see how much each skill gets used, and slice it by person or product?**

You can, with the Claude API's beta organization Analytics types. `BetaAnalyticsSkillActivity` holds per-skill activity data for a given day. The dimension for grouping skill activity is `BetaAnalyticsSkillGroupBy`, which takes one of three values:

```
BetaAnalyticsSkillGroupBy = "product" or "rbac_group_id" or "user_id"
```

Slicing by person means `"user_id"`, slicing by product means `"product"`, and the remaining option, `"rbac_group_id"`, groups by group ID. These are the same three values that the artifact and plugin grouping types, `BetaAnalyticsArtifactGroupBy` and `BetaAnalyticsPluginGroupBy`, accept.